Starting a Claude Managed Agents session from the shell takes two IDs, one for the agent and one for the environment. If those resources are kept as repository files and were applied with the `ant` CLI's `ant apply` command, you can find an ID by way of the file name. Look under `resources` for the entry matching the file, such as `./agents/summarizer.md`, and read its `id` field. The file that holds these entries is `claude-lock.json`.